**`/v1/tunnels`: two "Not eligible" entries**

The endpoint `/v1/tunnels` on the Claude API belongs to MCP tunnels on Claude Platform, a research preview feature that links a workspace to private Model Context Protocol (MCP) servers running inside an organization's network. Two data handling programs are assessed for this endpoint, and it qualifies for neither.

| Program | Status for `/v1/tunnels` |
| --- | --- |
| Zero data retention (ZDR) | Not eligible |
| HIPAA | Not eligible |

The ZDR entry carries a note that the feature is a research preview. The HIPAA entry has no further detail.